**Should my monitoring script be claiming work items on a self-hosted Managed Agents environment?**

*I'm new to self-hosted sandboxes and writing an ops script. Do I need to claim work and send keep-alives from it? And which key goes in it?*

No claiming is needed. With self-hosted sandboxes in Claude Managed Agents (beta, header `managed-agents-2026-04-01`), the worker helpers run the loop that claims work items and keeps them alive, so you never call those endpoints directly. What belongs in your monitoring or operations tooling is the pair of calls for reading work queue statistics and for stopping a session's work item. Authenticate both of those with your organization API key.